On Claude Platform, "computer use" means having Claude operate a desktop environment through the Claude API. Claude views screenshots to see the current state and asks for mouse and keyboard actions to change it. The tool is client-side, so the requested actions run in an environment that your application supplies. That environment has to be sandboxed: a dedicated virtual machine qualifies, and so does a container, in either case with minimal privileges.